Restoring an old sailboat takes a couple of years, and one owner has been consulting the same repair-advice chat since the hull came out of the water. The app's developer can see the history approaching the context window, the limit on how much conversation Claude can take in, and has no wish to write and maintain a routine that boils it down.

Compaction in the Claude API removes that chore. Claude writes a summary on the server, and the summary stands in for the older turns, so a long conversation or agent task keeps fitting with no summarization code from the developer. The API offers two kinds, both in beta: compaction on demand, started by a request from the app, and compaction at a token threshold, started by the API. Anthropic advises the on-demand kind wherever it is available.